**Print mode and `/status` in file transfer troubleshooting**

Print mode (`claude -p`) is one reason that no file moves in an experimental connector file transfer while Claude shows no error. Start an interactive Claude Code session instead. `/status`, run at the Claude Code prompt, helps with a second cause of the same symptom: being signed in to another organization. If that is the case, sign in with the account that you added the connector to.